**A ticket of ours just says a feature is moving from beta to GA, with no data words in it. Would claude-for-legal's launch-watcher still pick it up?**

Yes. The launch-watcher agent in the Product Counsel Plugin flags "beta" to "GA" transitions because commitments change at that point. Its privacy trigger list has two other entries that go beyond data vocabulary. One covers tickets naming a third-party vendor that is not on the approved list. The other covers tickets mentioning country names, which the agent treats as a sign of jurisdictional expansion. All three apply in addition to the patterns in your risk calibration table.